**Making sure both an environment and a version were supplied**

A deployment command that needs two values, an environment as `$1` and a version as `$2`, can confirm that both arrived with one bash line:

```markdown
!`test -n "$1" -a -n "$2" && echo "OK" || echo "MISSING"`
```

Next comes a `$IF($1 AND $2, ..., ERROR: ...)` block in the prompt, whose error text shows the correct call: `Usage: /deploy [env] [version]`. For Claude Code plugin commands, the plugin-dev plugin's command-development reference in anthropics/claude-plugins-official documents this as the Required Arguments pattern.